**I'm new to Claude Managed Agents and just ran the Gate expense approver from the cookbooks. How can I tell whether the results look normal?**

Look at the spread of outcomes. The example's README in Anthropic's claude-cookbooks repository says that a healthy run "produces a mix of `approve`, `reject`, and `escalated` decisions, never all of one lane." If all twelve sample receipts came back with the same decision, the run does not meet that description. A mix is expected because the receipts are built to reach every branch of the expense policy: some should auto-approve cleanly, while one travel charge always escalates whatever its amount. The agent uses its `decide()` tool for clear approvals and rejections and its `escalate()` tool for ambiguous receipts.